Every request that the Rust MCP (Model Context Protocol) client from the 2026-07-28 tutorial sends to the Anthropic Messages API gets 120 seconds. The requests go to the base URL `https://api.anthropic.com` with API version `2023-06-01`, values stored in `ANTHROPIC_API_BASE` and `ANTHROPIC_VERSION`. The time limit, defined as `Duration::from_secs(120)`, is the constant `REQUEST_TIMEOUT`, which the client applies when it builds its `reqwest` HTTP client:

```rust
http: reqwest::Client::builder()
    .timeout(REQUEST_TIMEOUT)
    .build()
    .context("Failed to build HTTP client")?,
```